The owner of a secondhand bookshop catalogues boxes of donated paperbacks with a small C# program that asks Claude for a one-line blurb per title. He keeps a counter variable to guess how close the program is to its request allowance, and he doesn't trust the guess.

The Claude API reports rate limit information in response headers whose names follow the pattern `anthropic-ratelimit-*`. With the Anthropic C# SDK, those headers become readable when the call goes through `client.WithRawResponse`. `TryGetHeaderValues` takes a header name and fills an `out` variable, and `string.Join` makes the values printable:

```csharp
using var response = await client.WithRawResponse.Messages.Create(new MessageCreateParams
{
    Model = "claude-opus-5-6",
    MaxTokens = 1024,
    Messages = [new UserMessageParam { Content = "Write a one-line blurb for Moby-Dick." }],
});

if (response.TryGetHeaderValues("anthropic-ratelimit-requests-remaining", out var values))
{
    Console.WriteLine(string.Join(", ", values));
}
```

The blurb is still available afterwards through `await response.Deserialize()`.